**The 24-hour relaunch enforcement default in Claude Desktop**

Twenty-four hours became the relaunch enforcement default for Claude Desktop on 2026-09-04, with v1.46388.1, replacing the earlier default of 1 hour. The default is used only when no tier of configuration supplies a value. An administrator who wants a different number could, from that release on, deliver it through device management (MDM) as well as through served configuration. The key to set in either case is `relaunchEnforcementHours`.